**Q: I'm a blind developer and do everything through a screen reader. Is the command-line version of Claude Code something I can use?**

Yes. The Claude Code CLI can be used with a screen reader. CLI stands for command-line interface, the form of Claude Code that you operate by typing in a terminal, where Claude helps you write, review, and ship code. A screen reader, the software that conveys on-screen text through speech or braille, can be part of how you work with it. The Claude Help Center has an article devoted to this combination, under the title "Use Claude Code CLI with a screen reader."